**I've got a plugin as a zip file from another team. Can I load it into Claude Desktop myself on Claude for Government, and will it follow me to my laptop?**

You can, provided your administrators allow users to add their own plugins. If they do, go to **Plugins** and click **Add**. From there you can install the plugin from its `.zip` file, or have Claude build a plugin for you instead.

It won't follow you. A plugin you upload or create exists only on the device where you added it, so the laptop would need its own install. Claude Desktop also shows a notice reminding you to install only plugins you trust, because Anthropic does not control uploaded plugins.